Regex patterns and BM25 natural language queries are the two search methods built into the Claude API's tool search tool. When neither is the right method, for instance because tools should be retrieved by embeddings, the developer can supply the search. Claude calls a developer-defined tool, that tool decides which tools match, and it returns blocks like `{"type": "tool_reference", "tool_name": "discovered_tool_name"}`. Expansion into full definitions is still done by the API, in the same way as for its own search. This pattern is a custom tool search implementation.